**Avoiding repeat downloads from the transparency log**

A verifier that wants fewer downloads from the beta Access Transparency transparency log can reuse only content that never changes, and only in its own cache. A shared cache is ruled out, since the Compliance API puts `private` in `Cache-Control` on every response under `/v1/compliance/transparency_log/` and adds `Vary: x-api-key`. The reusable responses are recognizable by `Cache-Control: private, max-age=604800, immutable`, a header reserved for full Merkle hash tiles and full entry bundles. Partial tiles do not qualify.